Seeing `programs.efs` (C#, Go: `Programs.Efs`) hold a value, or get one back, after the eligibility mark has been removed from a user profile can have a specific cause on Claude Platform. The platform's removal of its mark leaves a separate approval standing. In that situation, moving the customer's traffic is what ends Enterprise Frontier Safeguards (EFS) through the platform. The separate approval is the one that Anthropic gave to the customer's own application.